**`ToolUseContent` (MCP)**

`ToolUseContent` is a request from the assistant to call a tool, used in Model Context Protocol (MCP) sampling. Its required fields are `type` (always `"tool_use"`), `id`, `name` (the tool to call) and `input` (the arguments, which conform to the tool's input schema). `_meta` is optional.

```json
{
  "type": "tool_use",
  "id": "call_abc123",
  "name": "get_weather",
  "input": {
    "city": "Paris"
  }
}
```

The interface is deprecated as of protocol version 2026-07-28 (SEP-2577) and remains in the specification for at least twelve months.